**How long does the self-hosted Agent Proxy take to stop? I'm new to this and don't want to cut off requests.**

Claude Code's self-hosted Agent Proxy (beta) drains before it exits. When it receives `SIGTERM`, `SIGINT`, or `SIGHUP`, requests in flight get up to 15 seconds to finish, and the process exits within about 25 seconds.

An installed request hook can lengthen the wait. The proxy then waits up to the hook's timeout plus 5 seconds, if that is longer. For a systemd service with a request hook, raise `TimeoutStopSec` to the hook's timeout plus 15 seconds whenever that total is more than 30 seconds.